`messages.create()` and `client.messages.parse()` can both request JSON outputs, the Claude API structured outputs feature that makes Claude's response follow a JSON schema. The recommended one is `client.messages.parse()`, since it validates the response against your schema automatically. If you call `messages.create()` directly, pass the format in the request with this shape:

```
output_config: {format: {...}}
```